**Requirements for computer use**

Computer use in Claude Cowork and Claude Code, which lets Claude complete tasks by controlling the screen, is supported on macOS and Windows. The user has to enable it in the desktop app settings, and the desktop app must be awake and running. Anthropic's setup instructions at launch then had users pair the desktop app with the mobile app and try handing off a task from their phone.